A software architect types "find our design stuff and tell me what changed and who disagreed" and gets a scattered list of unrelated files. When results from Claude's Microsoft 365 connector are incomplete or irrelevant, the remedy lies in the prompt. She should be specific about what she wants and name locations such as site names, date ranges, or document types. "Search the Engineering team site in SharePoint for architecture documents" names both a place and a subject, and "Find emails from the last week about the Q4 budget" sets a date range. Exact phrases match better. Her three-part request works best broken into simpler, more focused questions. It also pays to double-check the spelling of names, projects, and technical terms. Prompts that name SharePoint or Teams need a work or school account.